**MCP error `-32021` (Missing Required Client Capability)**

Error code `-32021` is what a Model Context Protocol server MUST return, under SEP-2663 (created 2026-04-27), when it cannot service a request without returning `CreateTaskResult` (a task handle) and the client did not declare the Tasks extension. The error indicates the required extension. Its `message` text is non-normative. SEP-2663 is a historical record; the current specification is authoritative.

```json
{
  "jsonrpc": "2.0",
  "id": 1,
  "error": {
    "code": -32021,
    "message": "Missing required client capability",
    "data": {
      "requiredCapabilities": {
        "extensions": {
          "io.modelcontextprotocol/tasks": {}
        }
      }
    }
  }
}
```